**Questions and answers: how Cyera's AI leaders explained their Claude rollout**

Two people speak for the cybersecurity company Cyera in Anthropic's case study of its Claude Enterprise deployment: Steve Klementowski, VP of AI, and Joe Tustin, Principal Technologist, Applied AI. Their answers below concern a rollout that reached 88% weekly active usage across roughly 1,500 employees.

**Why not simply keep employees away from AI?**
Tustin's position was that refusal pushes usage out of view. In his words, "Saying no AI is not a strategy. You end up with people that use AI on their own, completely outside their company's network." He also said that companies worried about shadow AI need to give people a sandbox environment to test in.

**Was the goal only to save time?**
Klementowski said it was not, speaking about the Claude-based outreach skill that Cyera built from its top-performing business development representatives (BDRs). "It's not only a time-saving thing," he noted. "It's also trying to drive quality improvements."

**Did giving everyone access finish the job?**
Once access was solved, attention turned to what teams do with it. Klementowski held that Cyera had to invest in enablement, reasoning that "Learning these tools requires time in them."

**What was Cyera concentrating on next?**
At the time of the case study, Klementowski named two priorities: "Now we're focusing on the most strategic projects that we can take on, and how we can help level up our teams."